A museum's exhibit-planning agent on the Claude API looks up object after object, and curators can't tell whether it is still working. The developer's first idea was to ask for a status line on every step.

A more selective approach is to count. On each pass through the tool loop, check whether the response showed the curator anything. After several silent steps in a row, append a turn-scoped system message, which is an instruction that lasts until the next user message, asking Claude for an update:

```python
messages.append(
    {
        "role": "system",
        "content": "The user hasn't heard from you in a while: say in a few words what you're doing, then continue.",
        "clear_at": "next_user_message",
    }
)
```

Holding off for several steps means the reminder arrives only when it is needed. Anthropic's Python example waits for five. The pattern is in beta and uses `thinking-display-updates-2026-08-18` and `mid-conversation-system-clear-at-2026-08-21`.